Claude Sonnet and Claude Haiku received the same Claude API rate limits as Claude Opus in a change that Anthropic announced on June 26, 2026. The match applied at every usage tier, so within any one tier (Start, Build, or Scale) the three model families shared the same limits. It came as part of a broader increase in Claude API rate limits.